**Q: Is the `content-creation` skill in Anthropic's marketing plugin marked as user-invocable? And when is it supposed to apply?**

No. The frontmatter, which is the metadata block at the top of the skill's SKILL.md file, sets that field to false. These are two of its lines:

```yaml
name: content-creation
user-invocable: false
```

The description field in the same block says when the skill applies: "Use when writing any marketing content, when you need channel-specific formatting, SEO-optimized copy, headline options, or calls to action." SEO stands for search engine optimization. The skill is part of the marketing plugin in the anthropics/knowledge-work-plugins repository.